A scientist at a drug discovery company splits his week between two research programs. After moving from one to the other, he finds that a message in Claude Science (beta) is flagged, and Claude pauses or switches models.

His organization is in the Life Sciences Verification Program, which is in beta, and his admin has assigned him more than one use case. When both conditions hold, the thing to check is whether the selected use case matches the work he is doing now. It may still be set for his other program, and if so he can switch it. The Help Center article at https://support.claude.com/en/articles/16975617 shows how to check or switch a use case. This check is meant for people in the program who have several use cases assigned.